Same template, same data, same output on every run: that is the claim Orshot makes about how its images, PDFs and videos are produced. The result is fixed by those two inputs, the template and the data supplied to it. The term Orshot uses for this behavior, in its Claude marketplace connector listing, is deterministic template rendering.